# Design note: choosing a data source for a custom Claude widget

Before asking Claude for iOS to build a widget (beta on the Pro, Max, and Ultra plans), check that its data can reach it and that the refresh rate suits the purpose.

**Excluded sources.** A widget can't use:

- Claude Docs, including documents and sheets, although Google Sheets works
- Claude Data
- Most finance, health, or fitness apps, such as QuickBooks, TurboTax, Credit Karma, Stripe, and Strava
- Some other connectors (apps connected to Claude) that the directory lists under finance or health
- Connectors that start Claude Code sessions

A widget that needs one of these says so, for example "Can't use Stripe." Finance, health, or fitness information can still reach a widget through a connector you add yourself, a website, or an email.

**Limits on those routes.** Sites that need a key are unavailable to some widgets. When the widget's card reports that it "Can't reach" a connector you added, rename the connector to something short and plain, then retry.

**Scheduled tasks as a feed.** A scheduled task can use most apps you've connected to Claude, and that includes apps you connect after the widget exists. A widget that receives an app's content this way, or from a chat, shows no permission request. New content stops when the task is deleted. Removing content by deleting the widget doesn't guarantee that it is gone everywhere, since copies may remain in places like the chat where you made it.

**Freshness.** iOS decides when a widget loads new data. A widget you look at often can expect it every 15 to 60 minutes, with longer gaps possible at certain times of day, such as at night. A design that depends on minute-by-minute values doesn't fit that schedule.